The owner of a campsite-booking helper wants a dashboard to glance at between tuning rounds. The developer, who uses the lite version of Claude Platform's hillclimb report, considers overwriting `report.html` with a hand-built replacement.

The lite report shows no chart, no on-page diff and no dashboard, so this request does need something extra. If the team already has a viewer that it likes, that viewer should be used. Otherwise the developer builds a separate page: one self-contained `.html` file in the flow directory under its own name, never `report.html`, with its build script beside it. The page escapes every value read from disk, loads nothing from the network, covers what was asked for and links to `report.html` for the rest.

The builder's `report.html` remains the deliverable, and the `build-eval` grading sign-off still happens there.